As a cost technique for the Claude API, progressive disclosure keeps material out of the prompt prefix until the model asks for it: a reference document moves behind a tool, and rarely used tool schemas are deferred. The prefix gets smaller, yet the cost per completed task may not, since the model can spend extra discovery turns fetching content it used to read inline. Each such change needs a run against the project's eval. On the workload in Anthropic's cookbook, wrapping the manual in a tool cost the same as the configuration with explicit cache breakpoints and gave back accuracy.